The **Sessions** page of the Claude Console (`platform.claude.com/sessions`) is where you add a tunneled MCP server to an agent, as part of creating a Claude Managed Agents session. Your tunnel stack should already be running. Pick the workspace that holds the tunnel in the sidebar's workspace picker, then click **Create session**. Managed Agents is not the only consumer, since the Messages API can call the same servers. MCP tunnels on Claude Platform, which reach MCP servers in a private network, are in research preview.